A balance built on stale or unreconciled data is flagged before it is quoted in a prep doc from Anthropic's Claude for Financial Advisors plugin. The check applies where a connector exposes reconciliation status, as Envestnet/Tamarac does with `reconciliationStatus` and `lastReconciliationDate`. It accompanies a pull, per household and per account, of the period's holdings, market values, cash balances, large flows, income, fees, realized and unrealized gains, performance against benchmark, and allocation against target with drift. Orion Connect and Addepar are other example systems for this portfolio platform step of `/pre-meeting`.